To allow a Claude API request to use committed Priority Tier capacity and then confirm which tier handled it, a Python program needs one argument on the Messages API call and one attribute on the response:

```python
client = anthropic.Anthropic()

message = client.messages.create(
    model="claude-opus-4-8",
    max_tokens=1024,
    messages=[{"role": "user", "content": "Hello, Claude!"}],
    service_tier="auto",
)
print(message.usage.service_tier)
```

The argument is `service_tier="auto"`, and the attribute is `message.usage.service_tier`. Only organizations that already hold a commitment get Priority Tier, a legacy offering that can't be bought anymore.